An event-planning app has four export buttons on its roadmap: a sponsor pitch deck, a budget workbook, an editable vendor letter, and a printable schedule. The developer wants to know how many of these need a generator built in-house.

Anthropic provides four pre-built Agent Skills in the Claude API, and they line up with the four buttons. An Agent Skill gives Claude specialized expertise for a type of task.

| Export | Skill | Identifier | What the Skill does |
|---|---|---|---|
| Pitch deck | PowerPoint | `pptx` | Create and edit presentations |
| Budget | Excel | `xlsx` | Create and analyze spreadsheets |
| Vendor letter | Word | `docx` | Create and edit documents |
| Schedule | PDF | `pdf` | Generate PDF documents |

The identifier is the value used as `skill_id` when a Messages API request lists a Skill in `container.skills`, together with `type: "anthropic"`. Such a request also has to enable the code execution tool.